**Canceling a dream versus archiving it**

Canceling and archiving are separate operations in Dreams, a research preview feature that requires requesting access. On Claude Models on Google Cloud (Anthropic managed), `POST /v1/dreams/{dream_id}/cancel` is authorized by `dreams.cancel` and `POST /v1/dreams/{dream_id}/archive` by `dreams.archive`. Like creation with `POST /v1/dreams` under `dreams.create`, both need the User or Admin role when predefined roles are used. The two remaining permissions are read-only: `dreams.get` for `GET /v1/dreams/{dream_id}` and `dreams.list` for `GET /v1/dreams`.